**After creating a Claude WIF service account via the Admin API, do I need a second call to learn its ID?**

No extra call is needed. The create endpoint for Workload Identity Federation (WIF) service accounts, the non-human identities that federated tokens act as, responds with the new object. It includes `id`, which has the `svac_` prefix, along with `name`, `organization_role`, `created_at` and a `type` of `service_account`. An abbreviated response looks like this:

```json
{
  "id": "svac_...",
  "name": "inference-worker",
  "organization_role": "developer",
  "created_at": "...",
  "type": "service_account",
  "...": "..."
}
```

In the Python SDK, `client.organization.service_accounts.create` returns that object, so you can read `.id` from the result right away. That value is what a federation rule's target takes as `service_account_id`.